Shutting down a seasonal gift-recommendation bot, a developer revokes Anthropic's access to the shop's encryption key and expects Claude calls to stop that second. Ten minutes later the bot is still suggesting presents, and she wonders whether the revocation failed.

This delay is expected on Claude Platform. The key is a customer-managed key (CMEK), held in the shop's own key management service and used by Anthropic to encrypt the workspace's data; Enterprise Frontier Safeguards (beta) or Enterprise Data Controls grants access to the feature. After the key is revoked or disabled, requests can keep succeeding for up to an hour. After that, requests to the workspace fail.

One condition applies: the key must have taken effect on the workspace. A key attached to a workspace already serving traffic can take up to a day to do so. Revoking also doesn't delete data or undo reads that already happened.